Over 100 million tracks, 7 million podcast titles and 350,000 audiobooks, available to an audience of more than 713 million users in 180+ markets: these figures appear in Anthropic's case study of a Claude Agent SDK customer, and they describe Spotify. Anthropic's write-up calls the company the world's most popular audio streaming subscription service, and the numbers reflect its size when the case study was written.